**`ttlMs` and `cacheScope` in an MCP `tools/list` result**

`ttlMs` and `cacheScope` are the two caching fields on a Model Context Protocol (MCP) `tools/list` result in protocol version 2026-07-28, a result that is also marked `"resultType": "complete"`. `ttlMs` is a freshness hint expressed in milliseconds, so `300000` allows the tool list to be cached for five minutes. `cacheScope` indicates who may reuse the response. The full rules are defined by the caching utility of the MCP specification. The relevant fields of a result:

```json
"resultType": "complete",
"ttlMs": 300000,
"cacheScope": "public"
```